**Can't I just paste my task description in as the rubric? It already lists the topics I want covered.**

A topic list gives the grader too little to check. With Outcomes in Claude Managed Agents (beta), the description tells the writer agent what to make, and the rubric tells the grader agent how to check it. A rubric works when it draws lines that the grader can test. In the Claude Cookbook example, a brief on EV fast-charging economics, the task said only to cover demand charges and named-operator economics. The rubric required "a $/kW figure or a % of operating cost" and "the SEC filing itself", not a press release. The grader rejected two drafts on those lines: one lacked the figure and cited a news article, and the next cited a press-release exhibit. The task wording alone would have passed both.